Having decided what his new Claude Code plugin skill should contain, Tomas, a freelance developer, goes looking for a setup script to generate the folders. He remembers one from another skill tool.

For plugin skills he doesn't need it. The generic skill-creator uses `init_skill.py`, but Step 3 of the process in plugin-dev's skill-development skill says plugin skills are created directly in the plugin's `skills/` directory, with a simpler manual structure. Two commands do it:

```bash
mkdir -p plugin-name/skills/skill-name/{references,examples,scripts}
touch plugin-name/skills/skill-name/SKILL.md
```

The first makes the skill's directory with `references`, `examples` and `scripts` subfolders. The second creates an empty SKILL.md, the file every skill requires. Tomas replaces `plugin-name` and `skill-name` with his own names.